A mentor for junior programmers is tired of reviews that list only faults and that mix optional ideas with real problems. He wants a format with a set place for praise and for take-it-or-leave-it improvements.

The review template in the `review-pr-ci` command of the anthropics/claude-cookbooks repository has both. Its collapsible "Detailed Review" block contains four subsections:

```markdown
### Code Quality
[Analysis of code patterns, readability, maintainability]

### Security
[Any security considerations or concerns]

### Suggestions
[Optional improvements that aren't blocking]

### Positive Notes
[What was done well - be specific]
```

Code Quality covers patterns, readability and maintainability, and Security covers any considerations or concerns in that area. Suggestions is where optional, non-blocking improvements go. Positive Notes asks for specifics about what was done well. Items that need attention have their own place in the template, under "Actionable Feedback".